A developer is building a progress panel for a market-research product. The agent breaks large research jobs into stages, and she wants one listener that shows when each job is created, runs, pauses, changes stage, fails or finishes.

Claude Managed Agents (beta, header `managed-agents-2026-04-01`) reports this as `workflow_run.*` events. They arrive on the session's stream when the session's agent has dynamic workflows turned on. There are seven types:

- `workflow_run.created`
- `workflow_run.status_running`
- `workflow_run.status_idle`
- `workflow_run.status_ended`
- `workflow_run.error`
- `workflow_run.phase_started`
- `workflow_run.phase_ended`

Every one of them includes `workflow_run_id`, so the panel can group events by run with that field. The SDK spelling varies: Java uses `workflowRunId`, PHP uses `workflowRunID`, and C# and Go use `WorkflowRunID`.